**All I have from my tournament game is a score sheet. Can Claude's Chess Analysis plugin work from that, and what sort of questions is it meant to answer?**

A score sheet is one of the inputs it names. The Chess Analysis plugin for Claude includes a component called `chess-analysis`, whose description says to use it when someone wants a finished chess game reviewed or analyzed. The game can come from a PGN (a text format for recording chess games), a pasted list of moves or a score sheet. The `chess-analysis` component also applies when a player asks where they went wrong, why they lost or which moves were blunders, so any of those questions about your finished tournament game would fit.